**Q: My `/math-proof:siege` run quit after a round in which hardly any workers returned anything. Have I lost hours of work?**

Not if it stopped under the FLOOR rule, which ends a run when too few of a round's queries are answered or partial after the wave's one re-run. In that case the math-proof plugin's `/math-proof:siege` skill has Claude tell the user three things. The likeliest cause is a usage limit or an outage that cut the workers off. The run's files are intact. Giving the same `/math-proof:siege` line again in the same directory resumes the run once the cause has cleared. So wait for the limit or outage to pass, then repeat the original command in that directory.